The habit after a broken install is to wipe it and start clean, and the operator of a construction-estimating agent is about to do that. The agent runs on self-hosted Claude Managed Agents on GKE, and the sandbox chart reinstall, needed because GKE removed Agent Sandbox `v1alpha1`, has just failed.

Here `helm uninstall` is the wrong move, since it deletes the sandboxes' network policies. The operator should fix whatever caused the failure and rerun the whole reinstall step from the top directory of the server's release archive. When the only conflict is on `.spec.replicas`, `helm install` takes `--force-conflicts`:

```bash
kubectl -n cma delete sandboxtemplates,sandboxwarmpools --all
kubectl -n cma delete secret -l owner=helm,name=cma
helm install cma kubernetes/chart --namespace cma -f cma-values.yaml --wait --force-conflicts
kubectl -n cma rollout restart deployment
```

For any other cause, the flag stays off. The namespace, Helm release, values files, and `--set` options should be the environment's own.